Tools that cannot return anything are better switched off. In the quickstart for the beta Anthropic Terraform provider, the Claude Managed Agents environment has limited networking and lists no `allowed_hosts`, which leaves web search without results and web fetch without pages. The agent therefore gets one object per tool, with the tool name as the key, in the `configs` list of `agent_toolset_20260401` on its `anthropic_beta_agent` resource:

```hcl
tools = [
  {
    agent_toolset_20260401 = {
      configs = [
        { web_search = { enabled = false } },
        { web_fetch = { enabled = false } },
      ]
    }
  },
]
```